**Q: Which embeddings provider did Anthropic point people to in the Cookbook RAG guide, and could it handle specialist fields?**

Voyage AI. One evaluation answer in the Claude Cookbook guide "Retrieval augmented generation" (published July 2, 2024) named it as Anthropic's recommended provider of embeddings, going by the documentation of that period. According to that answer, Voyage AI had customized models for particular domains, with finance and healthcare given as examples, and it also offered bespoke fine-tuned models built for individual customers.

The guide's own Python pipeline generates its embeddings with Voyage AI. It needs a Voyage AI API key alongside the Anthropic one, plus this library:

```
%pip install voyageai
```